**Helm steps as the fallback, with setup as the exception**

A repair step for a Claude Enterprise MCP tunnel might give no directions for the tool you deploy with. Argo CD installs read the Helm directions in that situation, as do installs applied from manifests, Kustomize included. Rerunning setup is different for the manifest-based group. Setup never runs when the certificate option is your own server certificate, and that is the option demanded by their deployment method, `kubectl apply`.